# How to set up a telemetry destination with the Anthropic TypeScript SDK (beta)

These steps use the beta resource `client.beta.organization.telemetryDestinations`. In the code, `client` is an SDK client, the ID variables hold your own IDs, and each `...Params` variable stands for the parameters object of that call.

1. **Create the destination.** `create` posts to /v1/organizations/telemetry_destinations and gives back a `BetaTelemetryDestination`. A GET on the same path through `list` shows the existing destinations as a `BetaTelemetryDestinationsPageCursor`.
2. **Test it.** `test` posts to /v1/organizations/telemetry_destinations/{destination_id}/test. Its result is a `BetaTelemetryDestinationTestResponse`.
3. **Add a workspace.** `workspaces.add` posts to /v1/organizations/telemetry_destinations/{destination_id}/workspaces/{workspace_id} and returns a `BetaTelemetryDestinationWorkspace`. Pass the workspace ID first.
4. **Check the workspaces.** `workspaces.list` takes the destination ID first, issues GET /v1/organizations/telemetry_destinations/{destination_id}/workspaces, and returns a `BetaTelemetryDestinationWorkspacesPageCursor`.

```ts
const destinations = client.beta.organization.telemetryDestinations;

const created = await destinations.create({ ...createParams });
const testResult = await destinations.test(destinationID, { ...testParams });
await destinations.workspaces.add(workspaceID, { ...addParams });
const attached = await destinations.workspaces.list(destinationID, { ...listParams });
```

## Later changes

Three methods address one destination at /v1/organizations/telemetry_destinations/{destination_id}. Use `retrieve(destinationID, { ...params })`, a GET, to read it, and `update(destinationID, { ...params })`, a POST, to change it. Each returns a `BetaTelemetryDestination`. Use `delete(destinationID, { ...params })`, a DELETE, to remove it, with `BetaDeletedTelemetryDestination` as the result.

To take a single workspace off a destination, call `workspaces.remove(workspaceID, { ...params })`. It sends DELETE to the path that `add` uses, also takes the workspace ID first, and returns a `BetaDeletedTelemetryDestinationWorkspace`.